**I keep seeing "Blaze SQL" and "BlazeSQL" around the Claude marketplace. Are those the same thing, and what is it for?**

They are the same product. The Claude marketplace lists the plugin under the title Blaze SQL, and the listing's description writes the name as one word, BlazeSQL. According to that listing, the plugin lets Claude query a company's database or data warehouse, and it gives Claude all the context necessary to get the correct answers. That promise of correct answers is the listing's own claim. Someone whose data lives in a warehouse such as Snowflake or a database such as PostgreSQL would use Blaze SQL so that Claude can query that data.